**A conversation while pairing on a queue dashboard**

Two engineers are adding a dashboard for their self-hosted Claude Managed Agents environment (beta, header `managed-agents-2026-04-01`).

**Ines:** Do we have to write the code that claims work and keeps it alive?

**Tomas:** Not on our Claude API setup. The worker helpers take care of the claim and keep-alive loop, so we never call those endpoints ourselves. It would be different on Claude Models on Google Cloud (Anthropic managed), where you write your own worker and it calls the Environments Work endpoints.

**Ines:** Then the dashboard only reads statistics. Show me.

```python
import os

import anthropic

client = anthropic.Anthropic()

stats = client.beta.environments.work.stats(os.environ["ANTHROPIC_ENVIRONMENT_ID"])
print(f"depth={stats.depth} pending={stats.pending}")
```

**Tomas:** That is the Python SDK form, and TypeScript and Ruby use the same `client.beta.environments.work.stats()` name. From a terminal it is `ant beta:environments:work stats`.

**Ines:** Why print both numbers? They sound alike.

**Tomas:** They describe different stages. `depth` counts items nobody has claimed, which tells us when to add workers or raise a backlog alert. `pending` counts items a worker has claimed without acknowledging yet. The helpers acknowledge before processing, so we expect roughly zero, and a value that stays above zero means a worker stalled in that gap.

**Ines:** I could run this on the worker machine and save a deployment.

**Tomas:** With which key? The stats and stop endpoints accept the environment key too, but the intended setup is our organization API key from outside the worker host. Putting `ANTHROPIC_API_KEY` on that host would expose an organization-scoped credential to agent tool calls.